To keep an experiment sealed off, Priya shut off internet access for the environment her Claude Code cloud sessions use. Since then, the `npm install` and `pip install -r requirements.txt` commands that run automatically at startup have failed every time.

Those commands run from a SessionStart hook, which Claude Code triggers whenever a session starts or resumes. Installing dependencies means downloading them from package registries, and an environment set to the **None** network access level can't reach those registries, so such hooks fail.

If Priya wants the installs back, she needs a level that lets the registries through. **Limited** network access with the **Allow package managers** checkbox checked, the setting a new environment comes with, allows hosts such as registry.npmjs.org and pypi.org.